At an engineering consultancy, analysts upload their own add-ons to Claude every week, and Dmitri has been opening each file by hand to look for anything risky. He wonders whether an automatic check already happens at upload time.

The Compliance API reports this in the boolean `claude_ai_skill_plugins_scanning_enabled`, found in the `settings` array returned by:

```
GET /v1/compliance/organizations/{organization_id}/settings
```

The setting says whether skills and plugins are scanned for security concerns when they are uploaded. One exception matters for Dmitri: a member's own uploads are not scanned if that member's custom role does not include scanning. The endpoint does not reflect limits from a member's role, so a true value does not prove that every analyst's upload was scanned. He needs to check whether the custom roles his analysts hold include scanning as well.